**Getting distinctive front ends from Claude**

Developers who want creative, distinctive interfaces from Claude Opus 4.5 or Claude Opus 4.6 can steer the model through the system prompt of their Claude API request. One approach tells the model plainly that it drifts toward generic, "on distribution" outputs, asks for frontends that surprise and delight, and then directs its choices on fonts (typography), color and theme, animation (motion), and backgrounds. Anthropic's prompting guide supplies ready-made text that does all of this, enclosed in `<frontend_aesthetics>` tags.